Someone hoping to see their artifact appear on Explore shouldn't expect that to follow automatically from placing it on their Claude profile. Putting it on the profile, the page at claude.ai/u/your-username, makes the artifact public but doesn't list it on Explore. Being featured there is possible, because Anthropic may pick a profile artifact for Explore. Profiles are a beta feature on Ultra plans, and only Ultra plans can add artifacts to them.